MCP servers, which connect Claude to external systems through Model Context Protocol, are Anthropic's recommended tool for file operations and for API integrations. In the article "Extending Claude's capabilities with skills and MCP servers," dated December 19, 2025, the file operations named are reading from and writing to Google Drive and accessing local filesystems. API integrations are described there as connecting to services that don't have native Claude support.